Briefs, drafts and content can be handled from Claude at many stages: an authorized user can create them, revise them, approve them and publish them. Moving, restoring and deleting them is supported too. These actions form the content workflows of the AthenaHQ plugin, which connects Claude to AthenaHQ, a platform for measuring and improving brand appearance across AI answer engines.